**Consumer Terms of Service and Claude Science**

The Consumer Terms of Service are the Anthropic terms that apply when Claude Science is used on a Pro or Max plan. Two other things apply alongside them: the Anthropic Privacy Policy and the user's own Claude privacy settings, found in the Settings panel. Team and Enterprise plans are different, since they fall under the Commercial Terms of Service instead.